A subtitling service needs to hand an agent a transcript and collect a finished caption file afterward. So far, the developer pastes the text into a chat message and copies the result out of the reply, which is clumsy for long recordings.

On a self-hosted Claude Managed Agents server, data reaches a session and leaves it in two ways: through the sandbox's working directory, or through the Files API. Both routes serve for input and for output, so the transcript can arrive and the caption file can leave by either one.

With a local experimental worker, the working directory is the path passed to `--workdir` in `ant beta:worker poll`, such as `$HOME/cma-workspace`. The developer must create that directory first, because the worker doesn't create it. She should also read up on how long sandbox files last before she relies on collecting output later.